**How do I mark a tool argument as mandatory?**

*I want to declare a forecast tool whose `city` value is text and must always be given. Where does that go in a Claude Messages API request?*

Put it in `input_schema`, the part of a tool definition that describes the arguments. A definition also has a `name` and a `description`, and it sits in the request's `tools` array. Within the schema, `properties` declares `city` with type `string`, and listing `city` under `required` makes it mandatory. Anthropic's `get_weather` tool does exactly this:

```json
{
  "name": "get_weather",
  "description": "Get the weather forecast for a city.",
  "input_schema": {
    "type": "object",
    "properties": { "city": { "type": "string" } },
    "required": ["city"]
  }
}
```